`schema_enforcement_failed` is how a fallback attempt stops in rare cases under the Claude API's server-side fallback beta. It can occur when a request has a schema, the requested model is Claude 5.5 or earlier, and you list a model later than Claude 5.5 in `fallbacks`; that attempt follows the later model's rules. Listing is the only route to such a model, because `fallbacks: "default"` skips it and the refusal can stand. If the request also has a strict server tool other than code execution, listing one returns a 400 error.